# RBAC Groups and RBAC Roles in the Claude API

The beta Organization endpoints of the Claude API expose two kinds of RBAC (role-based access control) object. An RBAC Group lives in the Claude Enterprise tenant and has Users as members. An RBAC Role belongs to the organization and grants permissions.

## Groups

`GET /v1/organizations/rbac_groups` returns the RBAC Groups in the tenant, and adding an ID, as in `GET /v1/organizations/rbac_groups/{rbac_group_id}`, returns one of them. That single-group path accepts two more methods: `POST` updates the group's name, and `DELETE` deletes the group.

Membership has its own paths:

```
GET    /v1/organizations/rbac_groups/{rbac_group_id}/members
POST   /v1/organizations/rbac_groups/{rbac_group_id}/members
DELETE /v1/organizations/rbac_groups/{rbac_group_id}/members/{user_id}
```

The first call lists the members, the second adds a User, and the third removes a User.

## How the source type limits changes

A group's source type reflects where it came from. Groups created via the API have source type `"direct"`, while groups provisioned by an identity provider have source type `"scim"`. Three limits apply to `"scim"` groups. They cannot be modified via the API, so the name update is unavailable. Their membership cannot be modified via the API, which rules out both adding and removing Users. They also cannot be deleted via the API while a directory is connected. Only the deletion limit carries that condition about a connected directory.

## Roles

Three `GET` calls read RBAC Roles. `/v1/organizations/rbac_roles` lists the roles in the organization, `/v1/organizations/rbac_roles/{rbac_role_id}` retrieves a single role by its ID, and `/v1/organizations/rbac_roles/{rbac_role_id}/permissions` lists the permissions that the role grants.